Speakers of Danish, Swedish, Norwegian, Dutch, Czech, Greek, Polish, Russian, Ukrainian and Turkish could have their spoken input transcribed in Claude Code from March 5, 2026 onward. Those ten languages joined the ones already available and raised the count to 20. The change was delivered in Claude Code 2.1.69 as an expansion of Voice STT (speech-to-text) support.